**Q: One Claude Tag channel has a `slack.workspace_id` starting with `E`. Is that bad data?**

It's valid. That value is the Slack org ID of your Enterprise Grid, the Slack structure that groups several workspaces under one company. In the Claude Tag API (beta, Claude Enterprise organizations only), a channel shared with a whole Grid can be stored under the Grid's own Slack ID instead of a workspace's ID. That ID starts with `E` and appears as the channel's `slack.workspace_id`.

To get those channels, call List Slack Channels with the Grid's ID as `slack_workspace_id`. This is also worth trying when a lookup under a workspace's ID returns an empty list for a Grid-wide channel.